# Memo to a new teammate: marking tools strict in a mixed tool list

You asked whether we could loop over every entry in our `tools` list and add `strict: true`. Please don't apply it across the board. Strict tool use, which that flag enables, makes Claude's inputs follow a tool's JSON Schema so our functions get correctly typed arguments. Two entries refuse the flag, though. The computer use toolset (`computer_toolset_20260801`) and the browser use toolset (`browser_toolset_20260801`) don't accept it, and the Claude API rejects a request that sets it on either. Have the loop skip those two entries.

You also asked whether moving between clouds would take the feature away. Strict tool use is stable on the Claude API, Microsoft Foundry, Claude Platform on AWS, Amazon Bedrock, Amazon Bedrock (bedrock-runtime), and Claude Models on Google Cloud, whether Anthropic managed or Google managed.

For model choice, we currently call `claude-opus-5-6`, which is supported. The other supported Opus IDs are `claude-opus-5-5`, `claude-opus-5`, `claude-opus-4-8`, `claude-opus-4-7`, `claude-opus-4-6` and `claude-opus-4-5-20251101`. Among Sonnet models, you can pick `claude-sonnet-5-6`, `claude-sonnet-5-5`, `claude-sonnet-5` or `claude-sonnet-4-6`. Haiku offers `claude-haiku-5-5` and `claude-haiku-4-5-20251001`. The Fable entries are `claude-fable-5-2`, `claude-fable-5-1` and `claude-fable-5`, and the Mythos entries are `claude-mythos-5-2`, `claude-mythos-5-1`, `claude-mythos-5` and `claude-mythos-preview`.

When you write the dispatcher, keep in mind that the schema guarantee applies when the stop reason is `tool_use`, so check that value before executing a call.